Wei administers Linux servers and runs Claude Code on a remote machine over SSH from the foot terminal. Shift+Enter and his Ctrl+Shift shortcuts did not work in those sessions, so he had taken to drafting longer prompts in an editor and pasting them in.

Claude Code 2.1.269 (September 11, 2026) improved keyboard support over SSH and in terminals that it does not recognize. The condition is that the terminal answers the kitty keyboard query, a check of the terminal's keyboard support. Terminals that answer it got Shift+Enter and Ctrl+Shift shortcuts. Examples are foot and Alacritty 0.16+.

Wei runs `claude --version` on the remote machine and updates if it reports something older than 2.1.269. His colleague who uses Alacritty checks one more number, since the Alacritty versions named for this improvement are 0.16 and later.